**What `"drop_block"` does to cost**

`prefix_mismatch_behavior: "drop_block"`, set under `thinking.block_binding` with the beta header `thinking-binding-controls-2026-08-01`, has the Claude API remove thinking blocks that fail the prefix check. On models with preserved thinking, such as Claude Mythos 5.2, a block fails that check when the content before it changed after Claude produced it. The removed blocks aren't billed. That doesn't make the option free, because dropping them can still cost more. It's meant for recovering a conversation after a 400 error, and shouldn't be sent on all conversations to hide errors.